A Java project in a `limited` Claude Managed Agents (beta) cloud sandbox may need Maven and Gradle hosts: `repo1.maven.org`, `repo.maven.apache.org`, `services.gradle.org`, `plugins.gradle.org` and `plugins-artifacts.gradle.org`. System packages come from the Ubuntu apt hosts `archive.ubuntu.com`, `security.ubuntu.com` and `ppa.launchpad.net`. The container hosts are `ghcr.io`, `registry-1.docker.io`, `auth.docker.io`, `production.cloudflare.docker.com` and `download.docker.com`. One setting reaches all three groups: `allow_package_managers` set to `true`. Anthropic can revise which hosts it includes. Since network access also permits uploads, injected instructions in untrusted content could copy sandbox files to these hosts.